The British newspaper aesthetic in Claude Academy's company newsletter prompt is defined by what it excludes and what it requires. The prompt tells Claude: "no gradients, shadows, rounded corners, or bright colors. Print-like typography with tight leading." It then asks for institutional publishing elements, namely standfirsts, pull quotes with left borders, desk attributions and sourced charts using Chart.js. It also says the result should look hand-crafted by an editorial designer.